The required beta headers list for fast mode holds a single header, `fast-mode-2026-02-01`. It is listed for one pairing of API and model: the Messages API with Claude Opus 5. No other fast mode model appears on that list, and neither does Managed Agents. Fast mode is Claude's faster inference configuration, and a beta header is the means of accessing experimental features and new model capabilities before they become part of the standard API.